**When a project's sandbox entry seems to have no effect**

If a Bash sandbox setting you added for a single Claude Code project is not being honored, managed settings are one place to look. Claude Code may disregard project-level entries when, for example, managed settings give `allowUnsandboxedCommands` the value `false` or `allowManagedDomainsOnly` the value `true`. The file affected is `.claude/settings.local.json`, the one whose sandbox settings are scoped to one project rather than applied across projects.